**`prefix_mismatch_behavior` and misplaced effort messages**

`prefix_mismatch_behavior` is the Claude API setting that governs how invalidated thinking blocks are handled. It matters for per-message effort (beta) on models with preserved thinking, where three edits to the effort `system` message invalidate the thinking blocks that follow it: inserting it earlier in the history, moving it, and removing it. The way to avoid all three is to add the message after everything already sent and then leave it at that spot in each later request.